After an update, an IT administrator gets two tickets. One developer says the terminal now asks a question before remote access to a session starts. Another says remote access is off and wants it back.

Both tickets concern Remote Control in Claude Code 2.1.339 (December 7, 2026). That release changed Remote Control to ask in the terminal before it turns on by default, which explains the first ticket. Admins can still turn it on themselves with `remoteControlAtStartup`, set in MDM (device management) or in `managed-settings.json`.

The second ticket traces to another change in the same release: how `disableRemoteControl` is read. To get Remote Control back where it's now off, remove this entry from the settings files:

```
disableRemoteControl: true
```

The developer should look through each of their settings files for it.